**For the regional revenue bars in initiating-coverage, I assume each layer's starting height has to be the running total of the regions beneath it. Correct?**

Yes. The revenue-by-geography chart in Task 4 of the initiating-coverage skill, from Anthropic's anthropics/financial-services repository, makes four successive `ax.bar` calls of width 0.6 for North America, Europe, Asia-Pacific and Rest of World. Each call's `bottom` argument is the cumulative sum of the layers already drawn. The third layer shows the pattern:

```python
width = 0.6
p3 = ax.bar(x, asia_pacific, width,
            bottom=np.array(north_america) + np.array(europe),
            label='Asia-Pacific', color='#2ca02c')
```

Europe uses `bottom=north_america`, and Rest of World adds all three lower regions. The chart is titled "Figure 4 - Revenue by Geography (2020-2029E)" and saved as `chart_04_revenue_by_geography_stacked_bar.png`.